Which field gets `"claude-opus-5-6"` and which gets `"claude-sonnet-5-6"` when Opus is meant to advise Sonnet through the Claude API's Go SDK? Position decides the role. The executor, here Sonnet, is the top-level choice and goes in the `Model` field of `anthropic.BetaMessageNewParams`. The advisor, which must be >= the executor to avoid a 400, goes in the tool entry:

```go
{OfAdvisorTool20260301: &anthropic.BetaAdvisorTool20260301Param{
    Model: "claude-opus-5-6",
}},
```

That inner `Model` field belongs to `anthropic.BetaAdvisorTool20260301Param`, the struct for the beta advisor tool.